The WisdomAI plugin's tool list in the Claude marketplace includes two tools named for domain drafts, `create_domain_draft` and `get_domain_draft`. It also includes four domain deletion tools: `delete_domain_knowledge`, `delete_domain_metric`, `delete_domain_relationship` and `delete_domain_synonym_set`. These six names are among the 24 tools shown for WisdomAI, which its listing describes as the enterprise data harness inside Claude.